Yuki, a developer at a travel agency, trimmed her booking assistant's prompt down to a single sample exchange because she assumed more would be excessive. The Claude Cookbook recipe "Generate synthetic test data for your prompt template" (August 2024), a Python notebook for the Claude API, points the other way. It says that with the advent of prompt caching, there has never been a better time to add many examples to a prompt to improve performance. To build those examples, Yuki generates synthetic test cases, which are invented values for her template's double-braced variables, by running the notebook's code in a loop. She then gets a golden answer, the ideal reply, for each case by writing it herself or editing a draft from Claude, and adds the pairs to her prompt as multishot examples.